Twenty cents per million tokens is one fortieth of the $8 USD base input price, which is the same as multiplying by 0.025. That $0.20 USD is what Claude Fable 5.2 and Claude Mythos 5.2 charge for cache reads, a category that takes in both hits and refreshes of the prompt cache. Claude Fable 5.1 and Claude Mythos 5.1 compute their cache read price with that multiplier too.